`containment` is a field of the NCR (nonconformance report) contract, version 4, in Anthropic's claude-for-manufacturing plugin. The `ncr-writeup` skill emits the NCR and `root-cause-capa` consumes it. The field records where suspect parts physically are, as a list with one entry per location, ordered by urgency. All five location types must appear in that list, including any whose quantity is zero. The contract's reason is that an omitted location reads as "no parts there" rather than "not checked."